**API key** is a sign-in option in Claude's **Add custom connector** dialog, which adds a remote MCP server by its URL. You enter a key once, Claude stores it as the connector's credential, and everyone who uses the connector shares that same key. Not every form of the dialog includes this option. Where **API key** isn't offered, select **No sign-in** and put the key under **Request headers** instead.